The owner of a two-person advisory shop asks a developer to adapt Claude for Financial Advisors so that it files meeting notes automatically and tells her which positions to sell. The developer checks the plugin's design rules and finds that neither request fits.

On the first, Anthropic's contributing guide requires every write to an external system to pause for advisor approval. A skill, meaning one of the plugin's workflows, may draft a CRM note, a task or a client message, but it must stop and ask before anything leaves the session.

On the second, the guide allows no trade recommendations or execution. Skills describe options and surface data, and the advisor decides. What the developer can build is a skill that prepares the note for her sign-off and lays out options for her own judgment.